**Q: Claude in Chrome site permission prompt: what are my choices?**

There are three. The **New permissions required** prompt appears in the extension side panel, Claude Cowork, or Claude Code on websites where Claude in Chrome needs approval for every action, and it offers:

- **"Allow this action"**, which covers one action only. Claude asks again for its next action on the site, and this is the safest option in the extension.
- **"Always allow actions on this site"**, which gives ongoing permission for that website. Reserve it for sites you completely trust, since Claude may take unintended actions across the site.
- **"Decline"**, which prevents Claude from taking the action. You can then try a different approach or skip the task.